Someone signs in with Google Workspace SSO expecting their company's Claude seat and ends up on a free personal account. In Claude Enterprise plans and Console organizations that use SCIM provisioning, this can result from an email mismatch: the address sent at login differs from the one SCIM provisioned, no matching account is found, and organization creation is unrestricted, so the person skips past the organization. If the admin has restricted organization creation, as recommended, the same mismatch stops the person completely, and they see "Account creation is blocked".